**Total newcomer: what problem is "fallback credit" on Claude Platform supposed to fix?**

It addresses the cost of asking a different model after a refusal. When one model refuses a request and you retry on another, you would otherwise pay to cache the conversation twice. Fallback credit, in beta under the header `fallback-credit-2026-07-01`, avoids that: a retry that sends the refusal's token (found in `stop_details.fallback_credit_token`) is billed at cache read prices. Those prices differ by model. Most retries redeem the token the first time, so the usual flow is one refusal and one retry. Stepping down to simpler retries matters only when the API rejects the retry with a 400 error, and its purpose is to get the user an answer anyway.